A user who repeats a rule like "use the blue accent color for highlights" in each new chat about slides can save it once and have it apply to all PowerPoint conversations. The same goes for a favored slide structure or standing workflow context. The saved preference does not carry over to Excel or Word, whose Instructions are kept separately. In Claude for PowerPoint, the place to save it is the Instructions field, under Settings in the add-in sidebar.